**Before I point this at our warehouse, I want to check my understanding. Analytics Agent only runs SELECT queries and doesn't send anything that writes, correct?**

That matches what its listing says. The Claude marketplace page for the Analytics Agent plugin states: "It only sends SELECT statements." SELECT is the SQL statement used to retrieve data, so by that description, what the plugin sends to your warehouse or database are requests to read. This fits its purpose, which is to take a plain-English question, fetch a number and show how the number was calculated. Keep in mind whose statement this is. It comes from the plugin's marketplace listing, and it describes the kind of statement that Analytics Agent sends.